`fetchUI`, `startVideo` and the web SDK open/show path are the ways to start a Zoom Contact Center flow listed by the `build-zoom-contact-center-app` skill in the partner-built Zoom plugin. Starting the flow is step five of the skill's common lifecycle pattern. Step four comes first and registers listeners or delegates, which the skill says must happen before user interaction.